Changes to attestations and current results come from different places for a Claude Enterprise organization that tracks its **Security posture** page in claude.ai **Organization settings**. From November 5, 2026, attestation changes were recorded in the Activity Feed. Current results came from this request:

```
GET /v1/compliance/organizations/{organization_id}/security_posture
```

Both were released in beta as the Security posture data of the Compliance API.